**How long do I have to hang on to an old EFS key or bucket in Google Cloud?**

Until the `expires_at` time that the project's data controls list for it. For Enterprise Frontier Safeguards (EFS) on Google Cloud's Agent Platform, retrieve the project's data controls through the data controls API, which is called on the Claude API. An old key appears in `retired_keys` and an old bucket in `retired_buckets`. The move happens only after EFS stops using the item for new data, so keep it working while it has yet to appear there. Once listed, it must stay working, with the access that you granted, until `expires_at`. EFS and the data controls API are both in beta.